**My hourly Claude usage chart has gaps. I assumed the Usage and Cost Analytics API would send a zero row for quiet hours, so is data going missing?**

The API, which is in beta, doesn't send zero rows. A time bucket without usage or cost produces no rows at all. A recent bucket can also be absent because its data hasn't arrived yet, so a gap at the newest end of your chart doesn't prove that nothing ran.

Bucketing comes from the optional `time_bucket_width` parameter, which accepts `1m`, `1h`, or `1d`. It splits every combination of your grouped dimensions into UTC buckets of that width, and each row's `starting_at` and `ending_at` then mark the bounds of its own bucket.